Kofi manages a hardware store and has been asked to upload recent sales so Claude can suggest what to promote. He is staring at a reports menu, unsure which file is the right one.

The content-strategy skill in Anthropic's Small Business plugin names one export per app, each set to the last 90 days:

- **QuickBooks:** Reports, then the "Sales by Product/Service Detail" report, exported to Excel or CSV.
- **PayPal:** Activity, then Download, "Completed transactions" as CSV.
- **Square:** Reports, then Item Sales, exported as CSV.

Kofi needs only one of the three. Any one of them carries product name, date, revenue and usually quantity, which is everything the skill's sales analysis step needs. These exports are how the skill runs when no connector is linked.